**Q: I thought Claude Platform on AWS was SigV4-only. Does that rule it out for a quick script or something running in a browser?**

It doesn't. Besides SigV4 (AWS request signing), Claude Platform on AWS accepts short-term API keys, which are meant for situations where signing isn't practical. Browsers and simple scripts are typical cases. You mint a key with the token-generator package for your language, then pass it as `api_key` on the client. In Python:

```python
from anthropic import AnthropicAWS

# AWS_REGION and ANTHROPIC_AWS_WORKSPACE_ID are still required
client = AnthropicAWS(api_key="...")  # the short-term key you minted
```

These keys expire. A key lasts for the shortest of the duration you requested, the underlying credential's expiry, and 12 hours.